**Q: My impression is that Congress.gov's ready-made RSS feeds show less than its API does. Have I got that right?**

You have. The reg-feed-watcher source catalog in Anthropic's claude-for-legal repository describes the pre-built RSS at congress.gov/rss as narrower: it covers bills presented to the President, most-viewed bills and floor activity.

The broader option is the Congress.gov JSON API at `https://api.congress.gov/v3/bill`, which covers federal bills, laws and committee reports. The API requires a key, which is free and available by signing up at api.congress.gov/sign-up. Both addresses come from the catalog's check of May 2026, so verify them if either stops returning results.